**Questions and Answers: Practicing Out Loud with Claude's Voice Mode**

*Which Claude feature helps me rehearse for a job interview?*

Use voice mode, the spoken conversation feature in the Claude apps. Ask Claude to take the interviewer's role and to throw in follow-up questions that you have not prepared for. The same approach works for a negotiation or a hard conversation, with Claude playing the other side.

*What makes it feel like a real exchange?*

You speak and Claude replies aloud, with no need to touch the keyboard. A new question can go in as soon as you think of it, as it would with a person.

*The role-play is going in a direction I did not want. Must I wait for Claude to finish?*

No. Voice mode lets you interrupt Claude in the middle of a sentence.

*Can I practice Spanish or another language this way?*

Voice mode works in many languages beyond English, and support for those languages is in beta. For a language it supports, you can hear how something is pronounced and then try it yourself in a real back-and-forth.

*Will Claude notice which language I am speaking?*

It does not detect your language automatically. Either pick the language in settings before you start or prompt Claude to switch.

*What can I adjust before a practice session?*

There are four settings: the listening mode, the language, the voice Claude speaks with (one of several options), and, on paid plans, the model behind the conversation.